An event-catering company can automate supplier orders in two ways: have Claude work the supplier's website, or have it operate the kitchen's desktop ordering program. The developer wants the fixed token cost of each before choosing, and she plans to add a tool system prompt on top of whatever she finds.

The website route matches the browser use tool. Declaring `browser_toolset_20260801` with its default members adds about 6,600 input tokens to a request. The desktop route matches the computer use tool, where `computer_toolset_20260801` with default members adds about 4,500.

She should skip her planned addition. Each figure already covers the tool use system prompt along with the definitions of the member tools, the individual tools inside the toolset. Both tools follow standard tool use pricing, and screenshots and other tool results consume further tokens.